`x-should-retry` is a response header in the Claude Platform Plugins API, and its value `false` has a narrow meaning when you are checking whether a failed upload was stored. It warns against repeating the request without a check, and nothing more. The Create a plugin check, which resends the create, still applies. So does the Create a version check, which compares the plugin's versions with the `latest_version_id` recorded before the upload.